# Timeline: MCP Server Support in Claude Code, 0.2.31 to 0.2.49

Claude Code is Anthropic's agentic coding tool for the terminal. Five of its early 0.2.x releases changed how users added, debugged, started and scoped MCP servers. The Claude Code changelog records them in this order.

**0.2.31.** An MCP debug mode arrived. Running Claude Code with the `--mcp-debug` flag gave more information about MCP server errors.

**0.2.32.** Setup gained an interactive wizard. Running `claude mcp add` added MCP servers through a step-by-step interface. The wizard interface was later deprecated, in 0.2.108, in favor of other MCP commands.

**0.2.36.** Two more commands for adding servers appeared. The first imported MCP servers from Claude Desktop, and the second added a server written as a JSON string:

```bash
claude mcp add-from-claude-desktop
claude mcp add-json <n> <json>
```

**0.2.41.** Startup changed in two ways. The MCP server startup timeout became configurable through the `MCP_TIMEOUT` environment variable, and the startup of MCP servers stopped blocking the app itself from starting up.

**0.2.49.** The existing MCP server scopes received new names. The scope previously called "project" became "local", and the scope called "global" became "user".

Read in sequence, debugging came one version number before the wizard, the import and JSON commands followed the wizard, and the timeout setting preceded the scope rename.